**Turning on `fast_supported` for a model**

Setting `fast_supported` to `true` in a model's entry tells a self-hosted Claude Managed Agents server to accept fast mode for that model where it is off by default. That covers the `bedrock` provider and model gateways in any format other than `anthropic-messages`. Use it only if the provider actually serves that model in fast mode. With `vertex`, fast mode is not available at all.